To have Claude Opus 5.5 generate output at a higher rate from Python, a developer writes an ordinary Messages API call and adds one top-level argument. The answer is then read by looping over `response.content` and keeping the blocks whose `type` is `"text"`:

```python
client = anthropic.Anthropic()

response = client.messages.create(
    model="claude-opus-5-5",
    max_tokens=4096,
    speed="fast",
    messages=[{"role": "user", "content": "Explain dependency injection"}],
)

for block in response.content:
    if block.type == "text":
        print(block.text)
```

The added argument in this Python SDK call is `speed="fast"`, which opts the request in to fast mode.